A marketing operations manager has several Claude tasks that ran in the cloud, including a scheduled campaign summary. When her admin mentions switching off the older settings, she worries that she will lose them.

Earlier Cowork cloud tasks don't need Cowork or Cowork in the cloud to stay on. In an Enterprise organization, they keep working with Chat and Cowork unified, the new unified Claude experience, as long as the member's role has the right capabilities. The admin should check her role for Chat and for Code execution and file creation. Because her summary is scheduled, the role also needs Scheduled tasks.

Tasks that ran on a member's own computer follow a different rule. They open read-only when Cowork is off for the role or the organization, and scheduled tasks on that computer stop.